An eval case for a Claude Code plugin that has to write or edit files, run shell commands, fetch pages, or search the web needs an explicit grant for `Write`, `Edit`, `Bash`, `WebFetch`, or `WebSearch`. Suppose the cases change files and run only commands beginning with `npm test`:

```bash
claude plugin eval . --allow-tools Write Edit "Bash(npm test *)"
```

The flag doing the granting is `--allow-tools` of `claude plugin eval` (v2.1.269 or later). It applies to all cases in that run, and shell grants are refused where no sandbox backend exists.